**How sec-default routes its notice**

sec-default, the organization-security mod in Claude Code, sends its held-verdict notice past the user tier, the tier where plugins that a person installs sit. This follows the mod's `ui.log` row. The reason is structural: a hook of the person's that heard the line would be running inside sec-default's own `tool.check` hook, and the Claude Code engine leaves a hook out of whatever is raised from inside it.